**Got a 400 emptying `mcp_servers` on a Claude Managed Agents session. The agent has an `mcp_toolset`. Do I need to edit the agent first and retry?**

No edit to the agent is needed; one create request can handle it. The error appears because the session inherited the agent's `tools`, and that list still holds an `mcp_toolset` entry pointing at a server you're trying to remove. In the same `agent_with_overrides` object (the per-session override form in the Claude Managed Agents beta), override `tools` with a list that omits those `mcp_toolset` entries, then set `mcp_servers` to `null` or an empty array. Since a `tools` override replaces the agent's list completely, include every other tool the session should keep. If you'd rather clear `tools` entirely, that returns its own 400 error when the session's effective `skills` is non-empty, as skills require the `read` tool.